**Authentication method of the Claude Tag Snowflake connector**

The Claude Tag Snowflake connector authenticates with a Snowflake programmatic access token, generated for the dedicated Snowflake user that an admin creates for the agent. Key-pair authentication isn't supported. Snowflake publishes its own guide to programmatic access tokens at https://docs.snowflake.com/en/user-guide/programmatic-access-tokens, and the resulting token goes into the connector's connect form.